A platform lead is about to change how a widely used Claude Code slash command takes its input. The change will break existing habits, and she is already answering the same two error reports every week.

The command-development skill in the plugin-dev plugin (GitHub repository anthropics/claude-plugins-official) describes, in `documentation-patterns.md`, two parts of a command's documentation comment that fit. TROUBLESHOOTING covers common issues: known problems, solutions and workarounds. CHANGELOG records version history: what changed when, with breaking changes highlighted and migration guidance included.

These are the last two headings in the template's HTML comment:

```markdown
TROUBLESHOOTING:
  - If branch not found: Check branch name spelling
  - If permission denied: Check repository access

CHANGELOG:
  v1.0.0 (2025-01-15): Initial release
  v0.9.0 (2025-01-10): Beta version
```

She would pair each recurring error with its fix under TROUBLESHOOTING, then add a dated CHANGELOG entry that highlights the breaking change and tells users how to migrate.